Volunteers at a community radio station draw rectangles by hand around every schedule grid on old printed program guides, so that a text-recognition step knows where to read. The developer who maintains the pipeline wants that step automated.

Claude, called through the Claude API, can locate and label regions of an image. It can return a bounding box (the rectangle enclosing an element) for tables, form fields, chart elements or UI components. OCR pipelines like this one are a direct fit, as are form extraction, chart parsing, UI element location and other tasks that act on one region of an image.

The developer sends each scan with a prompt asking for every table as `[x1, y1, x2, y2]` in pixel coordinates. Those pixels refer to the image after Claude resizes it. Claude's spatial reasoning has limits, so a few results deserve a visual check first.